**Q: I'm fairly new to this and want to try the no-SDK RTMS example from the Zoom plugin. What language is it in, and what do I have to configure before it runs?**

The manual RTMS WebSocket example in the Zoom plugin for Claude (anthropics/knowledge-work-plugins) is JavaScript that speaks Zoom's RTMS media-streaming protocol without the SDK. It requires three modules: `ws`, `crypto` and `express`. Credentials come from three environment variables, `ZOOM_CLIENT_ID`, `ZOOM_CLIENT_SECRET` and `ZOOM_SECRET_TOKEN`. The server listens on the port in `PORT` and falls back to 3000 when that variable is unset.

```javascript
const WebSocket = require('ws');
const crypto = require('crypto');
const express = require('express');

const CLIENT_ID = process.env.ZOOM_CLIENT_ID;
const CLIENT_SECRET = process.env.ZOOM_CLIENT_SECRET;
const SECRET_TOKEN = process.env.ZOOM_SECRET_TOKEN;

const PORT = process.env.PORT || 3000;
```